**Letting everyone build without losing oversight**

A systems administrator hears that the marketing and finance teams want to create their own apps. He has no objection in principle, but he needs to decide who may build what, who may open each tool, and how people sign in.

Major, a governed app-building platform on the Claude Marketplace, names three controls in its listing:

- Role-based access, which ties access to a person's role.
- Per-tool permissions, which are set for each tool individually.
- SSO/SCIM, meaning single sign-on and a standard for provisioning user accounts.

According to the listing, these "give IT control over what gets built and who uses it." That matches the administrator's concerns on both sides, creation and use. Teams can build their own tools in Major while his department governs them through these three mechanisms.